A yoga studio's booking site needs two buttons beside an embedded video panel: one that puts the member into the live class and one that takes them out again. The freelancer building it chose Component View of the Zoom Meeting SDK for Web, whose flexible UI components fit a custom layout and whose client comes from `ZoomMtgEmbedded.createClient()`. The Zoom plugin's web reference, in Anthropic's knowledge-work-plugins repository, gives one call for each button.

```javascript
await client.join({
  sdkKey: SDK_KEY,
  signature: signature,
  meetingNumber: meetingNumber,
  userName: 'User',
});
```

```javascript
client.leaveMeeting();
```

The join call is awaited and passes `sdkKey`, `signature`, `meetingNumber` and `userName`. The signature comes from an authentication backend, which the Meeting SDK requires. The exit button only needs `client.leaveMeeting()`.